**Q: Do I have to write the MCP Registry's `server.json` from a blank file? I'm new to this and don't know the format.**

No, the official `mcp-publisher` CLI can scaffold it. Change into your MCP server's project directory and run:

```bash
mcp-publisher init
```

The command generates a `server.json` template, the metadata file that later gets published to the MCP Registry (in preview), and fills in some information derived from your project. Treat the output as a starting point: open the file, read it, and edit it as necessary. For an npm package, confirm that `name` matches `mcpName` in `package.json`. Keep `description` within 100 characters, and remove entries your server doesn't use, such as an unneeded `environmentVariables` array.